Before Tomás, the tooling engineer on a game team, recommends an add-on for headset development, he wants to know what comes in it and whether any part runs on a developer's own machine. The add-on is the Meta VR plugin in the Claude marketplace, which serves Meta VR and Horizon OS development.

The "What's included" list on the plugin's page answers both questions. One component, named Metavr, is marked "Runs on your computer". Alongside it are agent skills, including these:

- hz-android-2d-porting
- hz-api-upgrade
- hz-immersive-designer
- hz-iwsdk-webxr
- hz-metavrx-layout-sdk
- hz-metavrx-ui-set

Tomás can therefore report that the Meta VR plugin combines a locally running component with skills for porting Android apps, upgrading SDK versions, immersive design, WebXR, multi-window layout and app UI.